Per-command network allow lists in Anthropic Sandbox Runtime (srt), which give one invocation extra allowed hosts under its `commandId`, provide attribution and are not a boundary between concurrent commands of one session. A sandboxed process that presents the id of another live invocation receives that invocation's allows. The srt README advises registering just before spawning the wrapped command and unregistering once the child exits or if it never started.

```typescript
const child = spawn(wrapped, { shell: true })
const unregister = () => SandboxManager.unregisterCommandNetworkLists(commandId)
child.once('exit', unregister)
child.once('error', unregister) // the child never started
```